Suresh Hoang's agent reads vendor documentation and scraped pages all day, and he worried that hidden text in one of them might talk it into doing something he never asked for. That threat is called prompt injection: an attack that tries to force the agent to deviate from the user's instructions. Anthropic says Claude Code's auto mode, which routes tool calls through a classifier in place of permission prompts, adds a layer of defense against it in two ways. First, tool results are scanned by probes for potentially malicious instructions. Second, auto mode checks that the actions Claude takes are aligned with the user's intent. Anthropic calls this a defense-in-depth approach and tested auto mode against an unguarded model to illustrate it.